An account executive has a renewal call in an hour. The customer's history is scattered: the deal record sits in the CRM, complaints sit in the ticketing system, delivery dates sit in the project tracker, and the rest is buried in email and chat. He wonders whether he really has to run the same search in every one of them.

With the Enterprise Search plugin from the Claude marketplace, he does not. The plugin treats all of a company's tools as one searchable knowledge base. A single query searches chat, email, cloud storage, wikis, project management, CRM and ticketing simultaneously. Using the `/search` command, he asks once about the customer, and that question goes to every connected source at the same time.